**Which fields can't I skip when setting up recurring sessions in Claude Managed Agents, and where does the timing go?**

Recurring sessions come from a deployment, a resource in the Managed Agents beta that fires sessions on a schedule. Its CreateDeployment body marks two fields as required: `agent`, which names the agent to run, and `environment_id`, which names the environment. The timing lives in a `schedule` object:

```json
{
  "agent": "agent_abc123",
  "environment_id": "env_abc123",
  "schedule": {
    "type": "cron",
    "expression": "0 20 * * 5",
    "timezone": "America/New_York"
  }
}
```

That object holds a `type` of `cron`, the cron `expression` and a `timezone`. In Python or TypeScript, the method is `client.beta.deployments.create`, and the SDK adds the `anthropic-beta: managed-agents-2026-04-01` header for you.